# How to select your Cloud Storage bucket for a workspace in the Claude Console

These steps apply to Enterprise Frontier Safeguards (EFS, in beta) with customer-owned storage, which keeps Sealed Safety Data in your own Google Cloud Storage bucket. They assume the bucket has passed its setup test.

1. Go to the workspace's Data retention page and choose the **Enterprise Frontier Safeguards** card.
2. Under **Sealed Safety Data storage**, pick your bucket.
3. Look for **Safety Case and Transcript storage**. This setting decides which bucket receives Transcripts and Safety Cases. They aren't sealed, so your team is able to read them. Where the page shows the setting, choosing the same bucket as in step 2 is allowed.
4. On Claude Models on Google Cloud (Anthropic managed), step 3 is mandatory: the save fails when no bucket is chosen under **Safety Case and Transcript storage**. Should the setting be missing from the page on that platform, reach your Anthropic account team before you save.
5. Save the workspace. If Anthropic refuses the bucket at this point, contact your account team before you connect a different bucket.
6. Verify the result. The save turns Anthropic Human Review off, a change that can need up to 2 hours. Open the Workspaces page and read **Case review by** in the workspace's side panel. A successful save shows **My organization**.

When **Case review by** shows anything else, open the workspace on the Data retention page again and click **Save** once more, even without editing anything. If that isn't possible, or the value still isn't **My organization**, hold back real traffic until you have contacted your account team.